Diego builds a support assistant in Go for a travel agency. Halfway through a chat the customer moves from browsing to booking, and the assistant needs different tools. His workaround is to end the conversation and start a new one. His manager separately wants a spending cap on each agent session.

Both wishes point to version 1.62.0 of the Anthropic Go SDK (anthropic-sdk-go), released on 2026-08-06. It added the `mid-conversation-tool-changes-2026-07-01` beta, which concerns changing tools partway through a conversation, and it added support for session budgets.

The same release added support for the advisor tool, pinned inference location, and skills auto-loading from GitHub. Diego should upgrade to 1.62.0 or later and remember that the tool-change capability arrived as a beta, identified by that exact dated value.